Upgrading to a new major version of the Anthropic Go SDK is how a Go application changes its Claude API version. All requests to the Claude API run under some API version, and the SDK uses the one that was current when its major version was released. Reaching `2026-10-21`, for instance, means moving to v2, whose module path is `github.com/anthropics/anthropic-sdk-go/v2`.

```bash
go get github.com/anthropics/anthropic-sdk-go/v2
```